Two needs arise when building on the Zoom Accounts API with the partner-built Zoom plugin for Claude, and each has its own place in the plugin's rest-api skill. For orchestration patterns, the place to look is the `examples/` folder, though the paths written there should not be treated as canonical. For discovering which endpoints exist and taking inventory of them, the intended file is the Accounts reference, `references/accounts.md`.